`/workspace` holds a session's files in self-hosted Claude Managed Agents, and those files can be lost in a rollback unless you save them to a `.tar` file for each session. Which sessions are at risk depends on the operation. In a database restore, they are the sessions created since the backup. In a redeploy of release 0.16.x or earlier, they are all the sessions that ran after the upgrade, regardless of when they were created.